The creator of a limerick-workshop app is drawing a diagram of where its data lives. He marks the assistant's conversations as "gone when the chat ends", as if each exchange were a one-off request, and pencils "ZDR?" in the margin.

Both notes need correcting for Claude Managed Agents (beta, header `managed-agents-2026-04-01`). A session is a stateful resource, and its transcript persists until you delete it. A workshop that finished last month therefore still has its transcript unless he removed it, and clearing old ones is a step his app has to take.

On the margin note, Managed Agents is not eligible for ZDR (zero data retention). The single exception is self-hosted Managed Agents under Legacy ZDR. Unless the app runs in that arrangement, the diagram should show session transcripts as stored and the feature as outside ZDR.